# Troubleshooting: missing or null fields in Get Plugin Usage responses

These entries cover the Claude API's beta endpoint `GET /v1/organizations/analytics/plugins`, which reports plugin installs and invocations for an organization.

**Rows have no `user_id`.** The field is returned only when the request grouped by it. Add `group_by[]=user_id`, and each row then carries a tagged user identifier such as `user_...`.

**Rows have no `product`.** The same rule applies, so add `group_by[]=product`. If you then see no `chat` or `office_agent` rows, nothing is wrong. Only `cowork`, `claude_code` and `chat_cowork_unified` have plugin attribution, and they are the only values this endpoint returns.

**`rbac_group_id` is absent, or `rbac_group_name` is null.** The tagged group identifier (`rbac_group_...`, matching the spend-limits API spelling) requires `group_by[]=rbac_group_id`. A null name beside it means that the group has been deleted or its name could not be resolved. Keep using the ID as the key.

**`chat_cowork_unified_metrics` is not in the response.** This object covers plugin use recorded while members had Chat and Cowork unified (Cowork's features inside claude.ai chat) turned on, and the API leaves it out where that experience is not available. When the object is present but a count is null, check whether you sent `starting_date`: in date-range mode a count that cannot be computed comes back null.

**`organization_plugin_id` is null.** Either none of the organization's own plugins matches the row, or the ID is unknown. When it is set, it is the ID that the Plugins API uses.

**Usage for one of our plugins looks too high.** Figures reported for an `organization_plugin_id` may include other plugins that share the same name.